Data goes into a Claude Managed Agents (beta) session and results come out of it, and a TypeScript application handles the two directions with methods that share one namespace. Going in, `upload` produces a file that the session mounts through `resources`. Coming out, `list` finds what the agent saved under `/mnt/session/outputs/` (alongside the mounted inputs, which are skipped as not `downloadable`), and `download` fetches an entry by ID. All three sit under `client.beta.files`.

```typescript
await client.beta.files.upload({ file: fs.createReadStream("data.csv") });
await client.beta.files.list({ scope_id: session.id, betas: ["managed-agents-2026-04-01"] });
await client.beta.files.download(f.id); // f is a downloadable entry from the list
```